A corporate trainer asks audiences quick questions during Zoom webinars. She wants a script that sets those questions up beforehand and collects the answers afterwards, and her colleague who writes the script needs the permissions for both stages.

The Zoom plugin in Anthropic's knowledge-work-plugins repository has a reference to granular scopes, which are OAuth permission strings tied to Zoom API endpoints. For webinar polls it lists these:

```
Create a webinar's poll    webinar:write:poll
Get a webinar poll         webinar:read:poll
Update a webinar poll      webinar:update:poll
List a webinar's polls     webinar:read:list_polls
```

Each of those four has `:admin` and `:master` variants. Collecting answers afterwards is a separate endpoint, "List past webinar poll results". According to the reference, it uses `webinar:read:list_past_polls` or `webinar:read:list_past_polls:admin`, and no `:master` variant is listed for it.